**Can I pass a calendar date, say next Friday, as the expiry for a Claude Files API upload in PHP?**

Expiry is given as a duration. In the Anthropic PHP SDK you add `expiresInSeconds` to `$client->files->upload()`, with a whole number of seconds counted from the moment of upload. The allowed range runs from 3,600 (1 hour) to 7,776,000 (90 days), so convert your target date into seconds from now and keep it within those bounds. Three days would be:

```php
use Anthropic\Core\FileParam;

$temporary = $client->files->upload(
    file: FileParam::fromString($content, 'report.txt', contentType: 'text/plain'),
    expiresInSeconds: 259200,
);
```

The value can't be changed after it's set, and expiry doesn't guarantee that the file is deleted. This header-free call requires SDK 0.43.0 or later.